**Is there a Claude plugin for working on Google Ads or Meta Ads accounts?**

Yes. Google Ads and Meta Ads Skills by PaidSync.ai is a plugin listed in the Claude marketplace at claude.com/marketplace/plugins/paidsync-ads-skills. PaidSync.ai describes it as a set of free ads skills that audit, fix and build Google Ads, Meta Ads, LinkedIn, GA4 and Tag Manager, so its reach is wider than the two ad platforms in its name. Each skill in the plugin handles one named job, such as ad-waste-finder for wasted spend or ad-budget-pacing for month-end spend projections. The marketplace page has an "Add to Claude" button.